**How to authenticate the Anthropic Python SDK from Google Cloud with WIF**

Workload Identity Federation (WIF) on Google Cloud has three runtime steps: get a Google identity token from the metadata server, exchange it at `POST /v1/oauth/token`, and call the Claude API with the access token that comes back. A successful exchange yields an `access_token` beginning with `sk-ant-oat01-` plus `expires_in`, measured in seconds. The Python SDK performs the exchange for you once the federation issuer, service account and rule exist in your Anthropic organization.

1. Write a token provider, meaning a function that returns a fresh Google identity token. Its audience is `https://api.anthropic.com`.
2. Pass that function to `WorkloadIdentityCredentials` along with your Anthropic resource IDs.
3. Use the client normally.

```python
import os
import anthropic
import google.auth.transport.requests
import google.oauth2.id_token
from anthropic import WorkloadIdentityCredentials

AUDIENCE = "https://api.anthropic.com"


def fetch_google_identity_token() -> str:
    request = google.auth.transport.requests.Request()
    return google.oauth2.id_token.fetch_id_token(request, AUDIENCE)


client = anthropic.Anthropic(
    credentials=WorkloadIdentityCredentials(
        identity_token_provider=fetch_google_identity_token,
        federation_rule_id=os.environ["ANTHROPIC_FEDERATION_RULE_ID"],
        organization_id=os.environ["ANTHROPIC_ORGANIZATION_ID"],
        service_account_id=os.environ["ANTHROPIC_SERVICE_ACCOUNT_ID"],
        workspace_id=os.environ.get("ANTHROPIC_WORKSPACE_ID"),
    ),
)

message = client.messages.create(
    model="claude-opus-5-6",
    max_tokens=1024,
    messages=[{"role": "user", "content": "Hello from Cloud Run"}],
)
print(next(block.text for block in message.content if block.type == "text"))
```

The second argument of `fetch_id_token` is the audience. Note that `identity_token_provider` receives the function itself, without parentheses. Google identity tokens last roughly 1 hour, and the SDK invokes the provider again and redoes the exchange ahead of expiry, so a long-running service needs no refresh code. A shell script has no such loop: if it outlives `expires_in`, it has to refresh on a timer and repeat the exchange.